`GET /phone/call_history_detail/{callHistoryId}` is one of the Zoom Phone endpoints on the old side of the API migration map in the Zoom plugin's phone skill. The plugin, a partner-built Claude plugin in anthropics/knowledge-work-plugins, maps it to a call element endpoint, so both the path segment and the path parameter change:

```
GET /phone/call_history_detail/{callHistoryId} -> GET /phone/call_element/{call_element_id}
```